**File type limits for skills under skill scanning (Claude Desktop on 3P)**

Skill scanning, the optional check for malicious skills in Claude Desktop on third-party (3P), comes with file type limits. While it is on, the app doesn't save a skill that contains:

- a file of an unknown kind that isn't UTF-8 text
- a `.zip` file inside the upload
- a `.git` folder

Older versions refuse more. Before 20.10192.0, `.so`, `.pyc`, `.pyo`, and `.node` files are also refused. Before 20.24353.0, so is any other version-control, build, or dependency folder, such as `dist`, `node_modules`, or `.venv`.